Some calls in a travel-itinerary planner are charged to the partner agencies that use it, while nightly jobs that refresh destination blurbs are paid for by the company itself. The backend lead is unsure whether every Claude API call in the codebase now has to opt in to a prerelease feature.

It does not. Linked billing, the Claude Platform feature that lets a customer link its organization to your app so that your requests can be billed to it, is in beta on the Claude API. Its beta header is `user-profiles-billing-2026-10-01`. The header is required only on requests that send `billing_policy`. So the planner attaches `user-profiles-billing-2026-10-01` wherever it includes `billing_policy`, and any request without `billing_policy`, such as a nightly refresh that sends none, can go without that header.